A game studio's build assistant keeps missing instructions that are definitely written down. The developer checks the command log and finds that Claude ran `head -100` on one instruction file and never saw the packaging steps further down.

The assistant uses an Agent Skill, a folder of instructions entered through `SKILL.md`, and its files form a chain:

```markdown
# SKILL.md
See [advanced.md](advanced.md)...

# advanced.md
See [details.md](details.md)...

# details.md
Here's the actual information...
```

This is the pitfall of deeply nested references. When a file is referenced from another referenced file, Claude might read only part of it. It might preview the content with a command such as `head -100`, which shows the first 100 lines, and end up with incomplete information.

The fix is to flatten the chain by linking both `advanced.md` and `details.md` directly from `SKILL.md`.